**If I run `/clear`, is my old conversation gone?**

*I've avoided `/clear` in Claude Code because I assumed it wipes the chat permanently. True?*

Not true. `/clear [name]` starts a new conversation with empty context, but you can still get back to the previous one. Resume it with `/resume`, or, within the same Claude Code process, restore it from the previous-session entry in the rewind menu.

The optional name labels the conversation you're leaving, so it's easier to spot in the `/resume` picker:

```
/clear login-bugfix
```

`/reset` and `/new` are aliases. If your goal is to free up context while continuing the same conversation, use `/compact`.